**Inputs review page**

An inputs review page, in the eval tooling of the `claude-api` skill, is a custom HTML page on which the user looks over the inputs of an eval set. It shows every input, each one in full, together with its id and its tags. The page also prints two things for the reviewer: the question they are answering, and how to answer it. The way to answer is in chat, referring to inputs by case id.